Ben Flusberg, Chief Data Officer at Cox Automotive, is quoted in Anthropic's case study as saying that "Claude consistently ranks among the most advanced generative AI models available, and continues to push innovation forward with each update." He also valued having Claude's Sonnet and Haiku models available via API in Amazon Bedrock, which he said let Cox Automotive optimize for latency, cost and accuracy according to each specific use case.